The `session_id` and `thread_id` path parameters of List Session Thread Events, a beta Managed Agents endpoint in the Claude API, determine whose events come back. Each is a string. `session_id` picks the session, and `thread_id` picks the thread within that session. They fill the two placeholders in the route `GET /v1/sessions/{session_id}/threads/{thread_id}/events`, so a request needs a value for each to form the URL.